**Briefing for a hiring manager reviewing a `/draft-offer` draft**

The `/draft-offer` skill in Anthropic's HR plugin (`human-resources`, in the `anthropics/knowledge-work-plugins` repository) returns a Markdown document titled "Offer Letter Draft: [Role] — [Level]". Its template has five parts, which appear in the order below.

**Compensation Package** is a table with five rows: yearly base salary, equity given as shares or units with a vesting schedule, a signing bonus where one applies, a target bonus stated as a percentage of base where one applies, and total first-year compensation. On equity, the skill recommends precision, which means naming the share count, the current valuation method and the vesting schedule.

**Terms** records four items: the start date, whom the hire reports to, whether the location is office, remote or hybrid, and the employment type. The template's placeholder for employment type reads `[Full-time, Exempt]`.

**Benefits Summary** gives the key benefits highlights that are relevant to the candidate.

**Offer Letter Text** is the letter itself, and the template opens it like this:

```markdown
Dear [Candidate Name],

We are pleased to offer you the position of [Title] at [Company]...
```

A reviewer can check this part for a personal touch. The skill suggests mentioning something from the interview process so that the letter reads warmly.

**Notes for Hiring Manager** is the final part. It contains negotiation guidance when that is needed, context on the comp band, and any flags or considerations for the manager.